`tscc_historical_pricing_summaries` is the tool that the LSEG Financial Analytics Plugin's `/analyze-bond-basis` command uses to track the historical basis. Claude is instructed to call it for both the bond future and the cheapest-to-deliver (CTD) bond, with these parameters:

```
tenor: "3M"
interval: "P1D"
```

With the price histories in hand, Claude assesses the basis trend, its volatility and its historical range.